`terminal_type` appears on each record from the Claude Code Analytics API (`/v1/organizations/usage_report/claude_code`) and tells which type of terminal or environment Claude Code was used in. Example values are `vscode`, `iTerm.app` and `tmux`; these three are illustrations and not a closed list. The field is a dimension, so usage by one user or API key in different environments on the same day lands in different records. It looks like this in a response:

```json
"terminal_type": "vscode"
```